**Why does `ant apply` reject my vault file?**

*I wrote the vault as Markdown and added a paragraph of notes under the frontmatter, the way I do for agents.*

The paragraph is the problem. In a Markdown resource file, prose fills the text field of that resource kind, and a vault doesn't have one. `ant apply` therefore refuses a vault Markdown file that contains prose.

Remove the notes, or write the vault as a YAML file in `vaults/`. It accepts just two fields: `display_name` and the optional `metadata`.

```yaml
display_name: Review vault
```

Confirm your `ant` CLI version too. Managing Claude API vaults from files requires 1.34.0 or later, which is newer than the 1.30.0 minimum for `ant apply` itself.